The proxy config file, `config/mcp-proxy.yaml`, is short in the MCP tunnels quickstart for Claude Platform (research preview). The macOS and Linux command that writes it is:

```bash
cat > config/mcp-proxy.yaml <<EOF
listen_addr: ":8080"
tunnel_domain: ${TUNNEL_DOMAIN}
tls:
  cert_file: /data/tls.crt
  key_file: /data/tls.key
routes:
  echo: http://hello-mcp:9000
EOF
```

Four keys sit at the top level. `listen_addr` gives the listening address, `tunnel_domain` takes its value from the `TUNNEL_DOMAIN` variable, `tls` locates the server certificate and key, and `routes` maps `echo` to the sample MCP server.